While adding a setting to a helper in the Anthropic TypeScript SDK, Mei realizes that it contradicts another setting. She considers logging a warning and picking one. In the same file she finds an older option that the SDK has long accepted and silently ignored, and she would like to start refusing it.

The CLAUDE.md guide in the anthropic-sdk-typescript repository treats these two cases differently. Two options that conflict are an error, not a warning, so Mei's helper should fail when both are passed. The older option needs more care. Rejecting an option the SDK used to ignore is a breaking change, so the guide says to deprecate it first. In this repository, deprecating an option means marking it `@deprecated` in its doc comment, and a deprecated option logs a deprecation message when it's passed.